How long does the record of an agent's run last in Claude Managed Agents? It lasts up to the point at which you delete it. That behavior comes from the nature of the session, which is a stateful resource, and the record that persists is its transcript. On zero data retention (ZDR), this beta product of the Claude API and Claude Platform on AWS is ineligible, other than self-hosted Managed Agents under Legacy ZDR.